**Q: What's the division of labor between a "latency search" and the normal eval hill-climb when speeding up a Claude app?**

A: The latency search handles the settings that have to be tested jointly. It measures model, effort and thinking together, then tries the other changes in combination on the best of those configurations. The eval hill-climb loop can't do that, since it makes one change per round.

The loop still has two jobs in a latency project on a Claude-powered app. It provides saved state, the on-disk record that survives interruptions and shows what was tried. It also climbs prompt-text changes, but only after the search has fixed the model and effort.